**Q: I want Claude Code mods off, but our hooks in settings files need to keep working. Later we may ship our own mods. What do I set?**

Both cases use `allowManagedModsOnly`, an option on the built-in guard, the policy mod Claude Code loads ahead of user-installed mods. Put it in managed settings:

```json
{
  "pluginConfigs": {
    "cc-plugin-sec-default@builtin": {
      "options": { "allowManagedModsOnly": true }
    }
  }
}
```

For no installed mod at all, set the option and don't enable any plugin that contains a mod; settings hooks are untouched. To run only your organization's mods, keep the option and install those mods so that they count as your organization's. Any mod that doesn't count is refused, including one your organization turns on for members on claude.ai.